When the output limit interrupts Claude mid-reasoning, the conversation can continue: the Claude API accepts the block that `max_tokens` truncated once a `user` message comes after it. Ending the request on that block instead would trigger a 400 error. The same status code results from moving the reasoning into a `user` message or attaching `cache_control` to it. All three errors are restrictions on thinking blocks, the response blocks that contain Claude's reasoning.